Tomás runs communications for a museum. He saved brand rules last month, then generated a revised set this morning in the conversation he still has open. He asks for a newsletter intro and wonders which version will be used.

The `/brand-voice:enforce-voice` command in Tribe AI's Brand Voice plugin for Claude Cowork searches in a fixed order and stops as soon as it finds guidelines. First comes session context, meaning guidelines generated earlier in the same conversation. Second comes the local file `.claude/brand-voice-guidelines.md` inside the user's working folder, and this step is skipped if no working folder is set.

Because Tomás generated guidelines earlier in this conversation, the search ends at the first step and the morning's version applies. In a new conversation with none generated, the search would move on to the file in his working folder.